Four status codes tell a client what has become of a statement submitted to the Snowflake SQL API v2. A `404` means the handle is unknown or has expired, a `422` means failure, a `202` means execution continues, and a `200` brings data. Per the snowflake-api skill in Anthropic's claude-tag-plugins repository, these come from `GET /api/v2/statements/{handle}`, whose query parameters are `requestId` and `partition`, an integer counted from 0 and left out when partition 0 is wanted.